**Q: First time using Managed Agents here! I ran `npm run dev` for the CopilotKit finance assistant and it seems to be up. Where do I go now, and what should I try?**

Open http://localhost:5173 in your browser; that is the web app for the copilot-kit-ag-ui quickstart in anthropics/claude-quickstarts. For a first message, the quickstart's CLAUDE.md (the project file Claude Code reads) offers this example prompt: "If I invest $500/month at a 7% annual return, what will I have in 20 years?"

Keep an eye on the server logs as well. The server logs a Console trace URL for each session, where a session is the Managed Agents conversation behind a chat thread. When Claude Code walks someone through setup, CLAUDE.md tells it to suggest a first prompt like the one above and to point out that trace URL.